# Deploying One Repository to Two Workspaces with `ant apply`

Suppose the same agent files must exist in a staging workspace and a production workspace on the Claude Platform. `ant apply` (`ant` CLI 1.30.0 or later) ties each lockfile to one organization and one workspace, and that shapes the setup.

**One lockfile per target.** The lockfile, `claude-lock.json` by default, records resource IDs together with their organization and workspace. The command normally finds it by searching upward from the current directory. `--lock-file <path>` replaces the search with an explicit file. Keep a separate lockfile for each organization or workspace, since `ant apply` refuses one that doesn't match the credentials in use.

**One matching identity per job.** In CI, prefer Workload Identity Federation, where the job presents an identity token, over a stored API key. The identity must reach the organization and workspace in the lockfile that the job uses. Credentials resolving to any other are refused.

**A rule scoped to a single workspace.** Enabling a federation rule for just the workspace in the lockfile removes the need for a workspace ID in the token exchange. A GitHub Actions job that names the environment `agents-prod` receives a token whose `sub` claim is `repo:<owner>/<repo>:environment:agents-prod`, which is the value the rule's `subject_prefix` must match.

The production job selects its rule and service account through environment variables:

```yaml
env:
  ANTHROPIC_FEDERATION_RULE_ID: fdrl_...
  ANTHROPIC_ORGANIZATION_ID: 00000000-0000-0000-0000-000000000000
  ANTHROPIC_SERVICE_ACCOUNT_ID: svac_...
  ANTHROPIC_IDENTITY_TOKEN_FILE: /tmp/gha-jwt
```

Before applying, it writes GitHub's OIDC token to the path in the last variable:

```bash
curl -fsS -H "Authorization: Bearer $ACTIONS_ID_TOKEN_REQUEST_TOKEN" \
  "$ACTIONS_ID_TOKEN_REQUEST_URL&audience=https://api.anthropic.com" \
  | jq -r .value > "$ANTHROPIC_IDENTITY_TOKEN_FILE"
```